**Q: How can I pull activity data on connectors and plugins for my organization? Rust, please. Is it one call or two?**

It takes two calls. The Anthropic Rust SDK gives connectors and plugins separate resources under the beta `client.beta().organization().analytics()` namespace, each with a single `list` method and its own parameter type.

For connectors, use `client.beta().organization().analytics().connectors().list(ConnectorListParams)`. It calls `GET /v1/organizations/analytics/connectors`, and awaiting it returns `Page<BetaAnalyticsConnectorActivity>`.

Plugin activity comes from `client.beta().organization().analytics().plugins().list(PluginListParams)`, which calls `GET /v1/organizations/analytics/plugins` and returns `Page<BetaAnalyticsPluginActivity>`. Since the item types differ, your code handles `BetaAnalyticsConnectorActivity` values from the first call and `BetaAnalyticsPluginActivity` values from the second.